Marta runs operations for a small translation agency and is buying Claude for her team. Her accountant asked her to get the company's tax registration number onto the account from the start, and she wonders whether she has to wait until the subscription exists.

She may not have to wait. Signup for a Claude Team plan can include an option to enter a Tax or VAT ID (value-added tax identification number). Whether the option is offered depends on the organization's location, so not every organization sees it. Marta enters her address information during signup, and if that address is eligible for tax purposes, an optional field for the ID appears. She types the number there. An ID can also be added after signup from Billing Settings, although billing changes made later apply only to future billing cycles.